Four ordinary mistakes in building a request body make the Claude API reject it: JSON that is malformed, a required parameter left out, a value of the wrong type, and an empty `messages` array. Sending `max_tokens` as a string is an example of the type mistake, since it has to be a positive integer. The other required parameters are `model`, holding a valid model ID, and `messages`, holding at least one entry. Each mistake results in 400 `invalid_request_error`.